**Every scanned plugin suddenly reads `scan_unavailable`. Should my job flag them all?**

*Our nightly inventory on the Claude Enterprise Plugins API got this across a whole response, and it would trigger a huge re-review.*

Hold off. When every scanned plugin in a response reads `scan_unavailable`, scan results might be unavailable. For that run, skip the `content_scan` tests on those plugins. Also avoid counting the result as a change to `content_scan` when you work out which already reviewed versions to download again.

Two patterns do deserve a flag: a plugin that reads `scan_unavailable` while others don't, and a plugin that reads that way in several consecutive runs.